**Q: Our deploy job uploads only the files that changed. Is that safe for updating a custom Agent Skill on the Claude API?**

It isn't. You update a custom Agent Skill's files by creating a new version, and each version is a complete snapshot rather than a delta. Any file missing from the upload is not carried over from the previous version, so a changed-files-only job would publish a version without its unchanged scripts and resources.

Have the job send the entire bundle every time. In the Python SDK:

```python
from anthropic.lib import files_from_dir

client = anthropic.Anthropic()

new_version = client.skills.versions.create(
    skill_id="skill_01AbCdEfGhIjKlMnOpQrStUv",
    files=files_from_dir("financial_skill"),
)
```

Requests that use `"latest"` or omit `version` switch to the new version immediately.